**Q: Updated Claude Desktop, still no line of org text above the message box. Isn't the status line on by default?**

It isn't. In Claude Desktop on third-party (3P), the status line, which is the line of your organization's own text above the message box in the Claude and Code tabs, is off until you set the `sessionStatusLine` key. Updating the app alone doesn't enable it. There is also a minimum version: the feature requires Claude Desktop 4.4212.0 or later. Check both conditions. Confirm that the device runs at least 4.4212.0, then set `sessionStatusLine` so that its `command` field points to the program you installed to print the line.